**Helpers that launch their own helpers**

Ingrid, a test engineer, saw inconsistent behavior across two laptops in July 2026. On one, the helper agents that Claude Code started did their work alone. On the other, they handed pieces to further helpers. She prefers a flat structure.

These helpers are subagents, and the default for nesting them changed twice that week. Claude Code 2.1.217 (July 21, 2026) stopped subagents from spawning nested subagents by default. Claude Code 2.1.219 (July 24, 2026) then raised the default depth from 1 to 3.

The variable `CLAUDE_CODE_MAX_SUBAGENT_SPAWN_DEPTH` controls the depth, and the value 1 disables nesting:

```bash
CLAUDE_CODE_MAX_SUBAGENT_SPAWN_DEPTH=1 claude
```

Setting it on both laptops gives Ingrid the same flat behavior on each.